Priya works in procurement at a company that runs Claude Desktop on a third-party platform (3P). Some mornings she wants a two-line answer about a supplier term. Other days she wants Claude to work through a longer job with many steps. She would rather not hop between separate places in the app for these two kinds of work.

Unified Claude is the feature that fits. It gives users of Claude Desktop on 3P a single **Claude** tab that holds both quick chats and longer agentic tasks. In current versions of Claude Desktop, Unified Claude is on by default, so Priya can simply open the **Claude** tab for either kind of request.

Her colleague Tom, a developer, should know that Code is not folded into that tab. Code stays separate from the **Claude** tab when Unified Claude is on.